**Troubleshooting: a Google Workspace user signs in with SSO but cannot reach the Claude organization**

*Applies to:* Claude Enterprise plans and Console organizations that use SCIM provisioning (automatic account creation from Google Workspace). Team plans do not have SCIM.

*Symptoms.* When SCIM and SAML single sign-on (SSO) send Claude different emails for one person, one or more of these appear:

- **"Account creation is blocked."** SSO succeeded, but Claude found no matching provisioned account. With organization creation restricted, which is the recommended setting, the person is blocked entirely.
- **A free personal account.** Without that restriction, the person bypasses the organization and creates or lands on a free account instead of the provisioned seat.
- **"Check which account you're signed in to."** The SSO callback shows an email other than the one entered at login.
- **Claude Code failure.** The Claude Code CLI reports an email mismatch error during authentication, and the person cannot connect to the organization.

*Confirm the mismatch in the Google Admin console.*

1. Open Apps → Web and mobile apps → [Claude app] → Auto-provisioning and see which attribute is mapped to the email field sent to Claude.
2. In the same app, open the SAML attribute mapping section and note the source of the email attribute.
3. Go to Directory → Users → [User] and compare the Primary email with any Alias emails.

*Judge the scope.* If most or all provisioned people show the same email format mismatch, the cause is systemic, and the fix lies in the identity provider's SCIM attribute mapping. With only one or two people affected, the issue is likely specific to those accounts, so inspect their profiles directly.